A finance analyst named Owen asked a colleague for a report of everyone in the company who is set up on Zoom Phone. The colleague's app already has a plain, unsuffixed permission for reading one person's profile, and she wonders if a plain one exists for pulling the whole roster.

None is listed. According to the granular scopes reference in the Zoom plugin of Anthropic's knowledge-work-plugins repository (`skills/oauth/references/granular-scopes.md`), which ties Zoom API endpoints to OAuth permission strings, the "List phone users" endpoint requires one of two scopes:

```
phone:read:list_users:admin
phone:read:list_users:master
```

The reference shows no unsuffixed `list_users` scope. Listing is also a different scope from `phone:read:user`, which belongs to "Get a user's profile". For Owen's report, the app requests the `:admin` or the `:master` version of `phone:read:list_users`.